Writing Claude Office add-in extension attributes for many users at once is handled by a script that makes a Microsoft Graph PATCH call for every filled-in cell of a CSV. Windows admins run `.\apply.ps1` in PowerShell, where `Import-Csv` reads the header. Admins on macOS or Linux run `bash apply.sh`, since the bash-only `read -a` array syntax fails in a bare paste into zsh. Both scripts read `users.csv`, which lists UPNs first, uses attribute keys as its other headers, and leaves a cell blank to skip it:

```
upn,gateway_token,gcp_region
alice@acme.com,sk-live-aaa,
carol@acme.com,,europe-west4
```